Zero Data Retention (ZDR) treats structured outputs, Claude Platform's feature for making a response follow a JSON schema from the request, as "qualified." The rating breaks down item by item:

- Prompts are not stored.
- Claude's outputs are not stored.
- The JSON schema is cached, for up to 24 hours after it was last used.
- Restrictions apply to Covered Models.

The schema is the only item that gets cached, and its 24-hour limit counts from the most recent use.